**Our image links are signed and the signature rotates. I've heard any URL change kills earlier thinking on the Claude API. True?**

No. For images and documents with a `url` source, the preserved thinking check, which confirms that history before a replayed `thinking` block is unchanged, compares the bytes and ignores the URL string. A rotated link that serves identical bytes passes.

The check breaks when the content behind the link differs from what was fetched the first time. That case is reported as pattern `image_url_resigned` with kind `media_content_changed`. If you see it, review your URL re-signing and re-upload paths for anything that changes the underlying file. For content referenced across turns, a `file_id` or base64 used from the first request is the recommended form.